**What the MCP Inspector destination guard covers besides OAuth**

The destination guard in MCP Inspector v2, which refuses link-local and cloud metadata addresses for OAuth traffic, also covers Server Card and AI Catalog requests. The web client sends those through its Node backend, where the guard runs. There is one exception: the hosting checks' **CORS (this browser)** probe is sent by the page itself, so that the browser's own CORS (cross-origin resource sharing) policy is what gets tested. The guard never applies to the MCP endpoint that you configured.